Moody's Credit MCP, according to its Claude marketplace listing, "powers AI applications and analytics workflows with GenAI-ready data and research needed for comprehensive credit analysis." The description names two kinds of consumers, AI applications and analytics workflows, and two kinds of content supplied to them, data and research. The stated goal of supplying that content is comprehensive credit analysis.